An editor-plugin author, Kofi, stores instruction bundles in a dictionary keyed by name, and the latest one loaded wins. A tester connected a new server offering `git-workflow`, and it quietly displaced the tester's own local folder of that name.

SEP-2640, the Model Context Protocol (MCP) Skills Extension (created 2026-04-23, Final), treats this as an impersonation surface. Skills (directories with a `SKILL.md`) do not have unique names across origins, so a malicious server can publish under a popular name.

Kofi's plugin, as the host, MUST resolve names within a per-origin namespace, identifying each server by a host-assigned label rather than its self-reported `serverInfo.name`. It MUST NOT let an MCP-served skill silently shadow, replace or intercept a same-named skill from any other origin, filesystem skills included, and it SHOULD show collisions to the user. A name points to whatever bytes its origin currently serves and implies no authorship or endorsement.